Elena manages a claude.ai organization for a consultancy whose developers are spread over six countries. Each time a Claude Code rule changes, she chases people to update their laptops, and she wants to edit the policy once.

Server-managed settings fit when you want one place to change policy for a claude.ai organization without touching each machine. They are one of the four delivery mechanisms for Claude Code managed settings.

Elena delivers the policy in the claude.ai admin console. An organization with a self-hosted Claude apps gateway can deliver it there instead. Claude Code fetches server-managed settings at startup and polls for them hourly, so she should plan around that interval when she edits a rule. Some changes need approval. The policy keys are the same as in a `settings.json` file, apart from a few that are tied to particular sources.